**Before editing a saved workflow script by hand**

Zoe, a DevOps engineer, saved a dynamic workflow script that Claude wrote in Claude Code last week. Now she wants to adjust it manually, but she would be guessing at what the script can call and how it behaves on resume.

The `/workflow-authoring` skill loads the reference for writing these scripts: the script API, resume behavior, quality patterns and worked examples. Claude normally loads it on its own before writing a script, so Zoe never had to think about it. Editing a saved script by hand is the case where she should run it herself first:

```
/workflow-authoring
```

The skill is available when dynamic workflows are enabled and requires Claude Code v2.1.248 or later.